**Q: If I type something loose like "fees" or "privacy", how does the commercial-legal amendment-history skill know which clause I mean?**

The amendment-history skill in Anthropic's claude-for-legal commercial-legal plugin carries a list that maps everyday terms to contract provisions:

- "indemnity" or "indemnification": the indemnification section
- "liability" or "liability cap": limitation of liability
- "termination": term and termination
- "data", "privacy" or "DPA": data protection provisions
- "IP" or "intellectual property": IP ownership and licenses
- "price", "fees" or "payment": payment terms
- "auto-renewal" or "renewal": renewal mechanics

So "fees" points to payment terms and "privacy" to data protection provisions. If a term is ambiguous and maps to more than one provision, the skill tells Claude to list the candidates and ask: "I found [N] provisions related to [term] — [list them]. Which one?"